`ThinkingConfigAdaptive` selects the mode in which Claude works out dynamically when to think and how much, with no token count supplied by the caller. It is the recommended mode for Claude 4.6+ models, and Claude API Java SDK code should prefer it to a fixed `budgetTokens` value on Fable / Mythos 5/5.1/5.2, Opus 4.6+ and Sonnet 4.6+.

```java
.thinking(ThinkingConfigAdaptive.builder().build())
```

The fixed budget is deprecated on Opus 4.6 and Sonnet 4.6 and draws a 400 on the rest of those models.